**Customizing plugin skills in Claude Cowork**

A plugin skill in Claude Cowork, such as the Marketing plugin's `/performance-report`, is a starting point. Users can customize it with their own practices and expertise, or save the work they have done as a skill of their own. One prompt covers both routes:

```
Make what we've done in this task so far into a skill, or edit the /performance-report skill with my feedback.
```

After a few minutes of conversation, the skill runs with the user's standards from then on.